**What exactly is a "batch action" in Claude's computer use, and can I hand it to a thread pool?**

A batch action is a single Messages API response containing several member `tool_use` blocks from `computer_toolset_20260801`, a short sequence planned together:

```json
[
  {"type": "tool_use", "id": "toolu_01HqCF3nJ4Vzr8sTkPZ2wxYA", "name": "left_click", "toolset_name": "computer", "input": {"coordinate": [640, 60]}},
  {"type": "tool_use", "id": "toolu_01Ppr3sZ3TnE9m6VUu4RyH2K", "name": "type", "toolset_name": "computer", "input": {"text": "pictures of cats"}},
  {"type": "tool_use", "id": "toolu_01Xf5W1sD8Q9aBcJ7kLmN2pQ", "name": "screenshot", "toolset_name": "computer", "input": {}}
]
```

Keep it out of the thread pool. The response shape matches parallel tool use, but these blocks must run one after another, in the order they appear in `content`. Later actions usually depend on earlier ones: here, `type` enters its text into whatever the click focused.